"Lay the groundwork" is the opening section of AI Fluency for Scientists, a beta course on Claude Academy. It advises developing a plan before giving an AI your work. The plan covers how you will collaborate with the AI and what data you feel comfortable sharing with it. Learners finish with an understanding of different approaches to collaboration and with rules for what they want to share.